Workbench, a tool in Anthropic's Claude Console, was renamed Playground. Anthropic announced the change in a claude.com changelog entry titled "Workbench is now Playground," which lists API as its account type and Engineering as its department. The same entry describes the renamed tool as supporting every Messages API parameter and offering templates for features like code execution and web search.